A Claude Enterprise organization can retrieve transcripts of Claude in Chrome sessions from the Compliance API's local session endpoints, in beta. The Compliance Access Key that the organization already holds is used for this, with the `read:compliance_user_data` scope. These sessions are identified by their `product_surface` value, which is `claude_in_chrome`.